An auto-repair chain uses the Claude API to turn mechanics' notes into customer explanations. The developer has already measured caching and found the strongest mixes of model, effort level and thinking setting. Five other speed ideas remain, and she is tempted to switch all five on and time the outcome.

In the measured latency search for a Claude API workload, those remaining ideas are handled in two steps. First, every change other than caching, model, effort and thinking is measured once on its own. Second, combinations, meaning sets of changes switched on together, are tried on the best configurations, where a configuration is one model, effort level and thinking setting taken together.

So she runs five individual measurements on her eval, then builds sets from those changes and tests them on her top configurations. Staging the work this way avoids crossing every change with every other, which no real eval can afford.